**Code Modernization plugin: which command kicks it off?**

Use the `/modernize` command:

```
/modernize
```

That command is the starting point for Code Modernization, the plugin in the Claude marketplace on claude.com that guides the modernization of legacy codebases such as COBOL, legacy Java/C++ and monolith web apps. Running `/modernize` begins the guided process, which first yields an assessment, an interactive map, the business rules mined from the code, and a plan for you to approve. The upgrade, rewrite or rebuild follows that approval.